A platform engineer at a museum is reviewing a draft deployment in which Claude operates a legacy cataloguing program. The draft reuses one long-lived container for every run, mounts a shared host folder, allows all outbound traffic and stores the API key next to the app for convenience.

All four choices differ from the recommended setup for computer use, the Messages API feature in which Claude reads screenshots and requests clicks and typing. Because on-screen text can mislead Claude, the desktop is isolated like this:

- Each session gets its own dedicated container.
- The container holds no credentials and no directories mounted from the host.
- The container can reach only the network hosts the task uses.

The program that calls the Messages API stays outside the container, and the API key stays outside with it. The engineer sends the draft back with those changes.